# Worked example: a district technology director configures Claude for Teachers

Dana directs technology for a US K-12 district and has been approved for a Claude for Teachers organization, which is a free Claude Enterprise organization for educators. Student accounts are not included. She has five goals.

**Goal 1: no personal Claude accounts on district addresses.** In **Organization settings**, Dana adds the district's email domain, publishes the DNS TXT record shown on the page, and clicks Verify. She then turns on Restrict organization creation, which prevents district emails from creating personal Claude accounts.

**Goal 2: district sign-in for everyone.** Dana connects the district's identity provider and turns on Require SSO (single sign-on). For automatic account creation she can choose just-in-time or SCIM provisioning, and she picks SCIM to provision members. She tells her staff that email invitations are now disabled, which happens once automatic account creation is on.

**Goal 3: one default model.** Organization settings lets an admin set a default model for the organization, so Dana selects one there.

**Goal 4: shared guidance.** The curriculum office has drafted guidance meant for all staff. Dana enters it in Organization settings as organization-wide instructions.

**Goal 5: documents for the purchasing office.** The purchasing office asks for procurement paperwork, and the superintendent asks about running more than one organization. Dana's district works with an Anthropic account team, so she sends both requests to her contact there. That contact is available to districts with an account team for procurement paperwork, security reviews, and multi-organization setups.

Four of the five goals were met inside Organization settings, and the fifth depended on the district having an account team.